**Q: I'm on the help desk. A user gets an error when signing in to the Claude add-in in Excel, and we connect straight to our cloud provider with no gateway. What should I check first?**

For a sign-in error in Claude for Microsoft 365 on a Bedrock, Vertex AI, or Foundry direct connection, check two assignments. First, confirm that the user's account is in the group assigned to the add-in. Second, if your organization requires it, confirm that the account is also assigned to the add-in's enterprise application in Microsoft Entra ID. The second check applies only where assignment to the enterprise application is required. End users who hit this error should ask their IT team to confirm both points.